Two identifiers sit side by side in Kwame's log file, one starting with `mem_` and one starting with `memstore_`. He maintains a tutoring agent for a language school, needs to remove one saved note about a lesson plan that was dropped, and is unsure which value goes where in the URL.

The Delete a Memory endpoint of the Claude API on Amazon Bedrock (beta) takes two path parameters, both strings, and their prefixes tell them apart:

- `memory_store_id` is the ID of the memory store that holds the memory, in the format `memstore_...`.
- `memory_id` is the ID of the memory to delete, in the format `mem_...`.

The store comes first in the path and the memory comes last:

```
DELETE /anthropic/v1/memory_stores/{memory_store_id}/memories/{memory_id}
```

Kwame therefore places the `memstore_` value after `memory_stores/` and the `mem_` value after `memories/`.